# Design note: supervising a Claude Code self-hosted runner with systemd

**Context.** We run a runner for a Claude Code self-hosted environment, a public beta feature on Team and Enterprise plans that executes cloud sessions inside our network. A systemd unit supervises it.

**Decision 1: `Restart=always`.** Some exits need a restart to recover. If the runner can't reach Anthropic for longer than its lease, as when its host sleeps, it can be removed from the environment, and it exits once it reconnects. The log can then hold a `[runner:fatal]` line with `runner record gone server-side`, or with `poll auth failed` after a longer outage. Since the runner doesn't register again by itself, the unit has to start it.

**Decision 2: one `RestartSec` for every case.** By default systemd waits the same `RestartSec` before each restart, whether the previous run was a failed start or a normal exit. We choose a value that suits both, and we alert on the unit's restart count.

**Decision 3: no logic based on exit codes.** The runner has no dedicated code for errors that recur on every start. An unsupported combination of flags and an API that stayed unreachable through the runner's own retries end with the same code, although only the second can clear by itself. How soon the runner exited is the signal for waiting longer, and the runner's output gives the reason.

**Known risk: the start rate limit.** The default limit is five starts in 10 seconds. When the unit reaches it, systemd stops restarting the runner. The person on call starts the unit again once the limit's interval has passed, or after running:

```bash
systemctl reset-failed
```